# Design note: storing `TelemetryDestinationWorkspace` records from the Claude API

**Context.** An internal tool adds workspaces to Claude API telemetry destinations, the places that receive workspace spans, and keeps a local table of the results. Each call to the Add a Telemetry Destination Workspace endpoint returns a `TelemetryDestinationWorkspace` object, which stands for one workspace on one destination's workspace list.

**Fields.** The object has four of them:

| Field | Content |
|---|---|
| `type` | `"telemetry_destination_workspace"` |
| `created_at` | Date-time at which the workspace was added to the list |
| `telemetry_destination_id` | ID of the telemetry destination (`tdst_...`) |
| `workspace_id` | ID of the workspace (`wrkspc_...`) |

**Decision 1: use a composite key.** The object comes without an `id` field. The pair of `telemetry_destination_id` and `workspace_id` is what identifies an entry, so the table's primary key is made of those two columns.

**Decision 2: don't name the table after coverage.** An early draft called it "covered workspaces", which is accurate for only one mode. Under `include`, an entry means that the destination covers the workspace. Under `exclude`, an entry means that the destination covers every workspace except that one. None of the four fields states which mode applies, so the tool records the mode with each destination and consults it before reporting a workspace as covered or left out.

**Decision 3: keep the API's timestamp.** The table stores `created_at` as returned rather than the local time of the request, since that value is the moment the workspace joined the list.